**Q: We use the current MCP Inspector from the `main` branch. What happens to it when the new one arrives?**

It is slated for deprecation and a move to a maintenance branch. The scope of the Model Context Protocol (MCP) Inspector V2 Working Group includes deprecating the existing Inspector on `main` in the `modelcontextprotocol/inspector` repository and migrating it to a `v1.x` maintenance branch. The group's charter, adopted on 2026-04-11, listed the migration with the status Planning and assigned it to the WG Leads, who lead the Working Group. That status describes the charter date, when the move to `v1.x` was still being planned.